If a science lesson foregrounds "Constructing Explanations," then every tier of its differentiated version constructs an explanation. The same holds for the other two NGSS (Next Generation Science Standards) dimensions: one crosscutting concept (CCC) lens is applied throughout, and one disciplinary core idea (DCI) is the content target for all students. These three dimensions are non-negotiable for states other than Texas. All tiers address the original Performance Expectation and carry every SEP (science and engineering practice), CCC and DCI element, hard cases included. This is Rule R2 (Three-dimensional scope preservation) of the `k12-lesson-differentiation` science reference in anthropics/k12-teacher-skills.